**Fresher memory plus a dry run of deletions**

An operator trialling memory stores on self-hosted Claude Managed Agents (beta) might want syncs more often than the 15 s default, say every 10 s, and a log of what would be deleted with nothing removed from the store yet. A Go worker gets this from two fields:

```go
environments.EnvironmentWorkerOptions{
    Workdir:             "/workspace",
    MemorySyncInterval:  10 * time.Second,
    MemorySyncDeletions: environments.MemorySyncDeletionsLogOnly,
}
```

For TypeScript, ten seconds is written `10_000`:

```typescript
new EnvironmentWorker({ client, environmentId, environmentKey, workdir: "/workspace", memorySyncIntervalMs: 10_000, memorySyncDeletions: "log_only" })
```

Python passes keyword arguments to `EnvironmentWorker`:

```python
EnvironmentWorker(client, environment_id=..., environment_key=..., workdir="/workspace", memory_sync_interval=10, memory_sync_deletions="log_only")
```